A student named Tomás is building a searchable directory of MCP servers as a course project. He pulls listings from the MCP Registry, which is in preview, and needs one function that decides which of two releases of a server is newer.

His directory acts as an MCP Registry aggregator, and aggregators SHOULD use four version comparison rules, listed in this order:

1. If one version is marked as "latest", it counts as later.
2. If both are valid semantic versions, semantic versioning comparison rules decide.
3. If neither is a valid semantic version, the published timestamps are compared.
4. If only one is a valid semantic version, that one counts as later.

Tomás needs all four because the Registry supports any version string format, so one server's history can mix `1.0.0` with something like `2025-06-18`. These rules are recommendations, and breaking changes may occur before general availability.